Embedding-based search supplied a growing portion of the results as more chunks were returned in the Claude Cookbook's hybrid RAG retrieval test, published September 13, 2024. Its portion climbed from 54.6% of the top 5 to 57.6% of the top 10 and 60.8% of the top 20, while Elasticsearch BM25's fell from 45.4% to 42.4% and then 39.2%. A chunk found by both methods counted half toward each. The contextual retrieval guide's Python function `evaluate_db_advanced` stores these shares as `semantic_percentage` and `bm25_percentage`.